**Do I have to write my own refusal rescue on Microsoft Foundry?**

*We just learned that our Foundry deployment can't use the server-side `fallbacks` beta. I was about to hand-code the retry in TypeScript. Is there anything ready-made?*

There is: `betaRefusalFallbackMiddleware`. It is a client-side middleware that you register on the TypeScript SDK client, and it stands in for the server-side `fallbacks` parameter, which on the Claude API re-runs a policy-declined request on a fallback model within one call.

Microsoft Foundry is one of three platforms where `fallbacks` is unavailable; Amazon Bedrock and Vertex AI are the other two. Claude Platform on AWS is a slightly different case, because Anthropic's documentation doesn't list the parameter for it. Register the middleware on all four platforms in place of sending `fallbacks`.